Ledger Reconciliation (`RECONCILIATION_LEDGER`) is, according to the tres-report-analyzer playbook in the TRES Finance plugin for Claude Code, the most complex TRES Finance report, with 7 tabs and 57 columns. The playbook prescribes a top-down strategy for it. Claude begins at the Summary tab and goes into the more detailed tabs only in places where a check has failed.